**Admin API writes compared with saves in the admin console**

An Admin API write to the Claude Desktop configuration passes through the same server checks as a save in the Enterprise Admin Console. The console, however, checks more before it saves. As a result, an API write can succeed while storing a connection that users' apps can't use. To avoid this, put every setting the provider requires into the document's `config` field, including how users authenticate.